An idea too large to fit in a single spec calls for a proposal to split it into phases, followed by a spec for the first phase. Claude receives this direction, along with the broader instruction to be opinionated about scope, from the write-spec skill of Anthropic's product-management plugin. Behind both lies the skill's preference for a spec that is tight and well-defined over one that is expansive and vague.